**The Claude Agent SDK and dynamic workflows (Python)**

The Claude Agent SDK for Python, package `claude-agent-sdk`, bundles the Claude Code CLI and drives it. Dynamic workflows, in which Claude writes a JavaScript script that orchestrates many subagents in the background, live in that Claude Code runtime. As a result, a workflow can be launched straight from Python code. The bundled CLI is recent enough (v2.1.154 or later) in SDK releases 0.2.90 and up. The SDK basics to know beforehand are `query()` and `ClaudeAgentOptions`:

```python
from claude_agent_sdk import ClaudeAgentOptions, query
```